**Per-host routing without configuring the app**

One host goes through one proxy, a second host through another, and a third is reached directly. An operating system can describe this routing in a proxy auto-configuration (PAC) script, and the Claude Desktop on 3P app honors it by evaluating the rules for each request. No proxy-related configuration is needed for this, because following the OS proxy settings, automatic proxy detection included, is the app's default behavior.